**New to this. How do I authenticate a batch request to Claude on Google Cloud (Anthropic managed)? Same bearer token as the regular Claude API?**

The header is the same, but the token is different. When you create a Message Batch on Google Cloud (Anthropic managed), the `Authorization` header carries a Google access token rather than an Anthropic API key. With curl, the headers look like this:

```bash
-H 'Content-Type: application/json' \
-H 'anthropic-version: 2026-10-21' \
-H "Authorization: Bearer $(gcloud auth application-default print-access-token)"
```

The shell runs `gcloud auth application-default print-access-token` and inserts its output after `Bearer`. The other two headers declare a JSON body and the API version `2026-10-21`. Send them with your POST request to the `claude.googleapis.com` batches URL, which has your project and workspace ID in its path.